A secondhand-bookshop network keeps a runbook template for every deployment, and its developer needs a "values to collect" section for linking a Claude agent to the private catalog MCP server.

For MCP tunnels on Claude Platform (research preview), the list depends on how the tunnel stack, deployed in your network with Helm or Docker Compose, gets its credentials.

Both modes need two values from the tunnel detail page in the Claude Console: the tunnel ID (`tnl_...`) and the tunnel domain (`abcd1234.tunnel.anthropic.com`).

With programmatic access, add:
- the federation rule ID (`fdrl_...`), from the **Rules** tab of the Workload identity page
- the organization ID, a UUID shown at `platform.claude.com/settings/organization`

Without programmatic access, add:
- the tunnel token, a secret revealed with the eye icon next to **Token**
- a CA certificate that you generate and register on the tunnel